**A fix that keeps undoing itself**

Lucía, a desk-side technician at an insurance office, edits a PC's local security policy to clear the Claude Desktop banner **A Windows security policy is blocking Claude's workspace**. Later her edit is gone and the banner is back.

Group Policy overwrites a change made in a device's local security policy, so the change belongs in the policy that sets the right. Claude's virtual machine on Windows runs under an account in the built-in `NT VIRTUAL MACHINE\Virtual Machines` group, which needs the **Log on as a service** user right.

Whoever manages Group Policy should do two things:

1. Add `NT VIRTUAL MACHINE\Virtual Machines` to **Log on as a service** in every Group Policy Object that defines that right for these devices.
2. Remove the group from **Deny log on as a service** if a policy lists it there.

The banner can appear in third-party (3P) and standard installs alike.